Updating existing sessions is the last step in investigating a Claude Managed Agents agent flagged by risk detection. It is needed because a session keeps the tools that it started with, even after the agent's tools change. The administrator first interrupts any sessions that are running. Then, for every session of that agent, the administrator either updates the session's tools or archives the session.